`status.type` is the Admin API field that gives the lifecycle stage of an Amazon S3 customer-owned storage bucket, your own bucket used with Enterprise Frontier Safeguards (beta). Each value matches a Claude Console status. `pending_configuration` (Needs setup) means registered but not yet activated. `available` (Ready) means activated, with no workspace using it. `active` (Active) means at least one workspace is set to use it. `draining` (Draining) means no workspace uses it now, but at least one did before.